`platformOverrides` is an object in a Claude Desktop on 3P `managedMcpServers` entry that holds settings per operating system under `win32` (Windows), `darwin` (macOS) and `linux`. On the matching system, each setting listed there replaces the entry's own, while one left out keeps the entry's value. Lists and maps are replaced, not merged. A mistake under any operating system drops the MCP server on all of them.

```json
"headersHelper": "/usr/local/bin/mcp-headers",
"platformOverrides": {
  "win32": { "headersHelper": "C:\\Tools\\mcp-headers.exe" }
}
```